Organization domain restrictions, set in the Claude Console among the web search and web fetch settings, apply in Claude Managed Agents sessions alongside each tool's own domain list. With them in place, `web_search` returns a result only when both the organization's list and the tool's list allow it. `web_fetch` returns an error result when either list excludes the URL, and the same check covers any URL that a redirect leads to.